An SEO audit service emails clients once its agent writes a closing summary. One audit finished, yet no email went out; a support rep had interrupted the session earlier that afternoon.

The audit was a workflow run in Claude Managed Agents (beta), an execution of a dynamic workflow that the agent wrote. When a run ends, the agent usually takes a turn on the ending notice, and that turn is where this service's summary came from. After a `user.interrupt`, that turn might not come. The run itself still reports its end by sending `workflow_run.status_ended`.

The service should key its logic to that event instead of the summary. When `workflow_run.status_ended` arrives following an interrupt, it has two choices: send a `user.message` to prompt the agent for its wrap-up, or read the run's `result` directly and build the email from that.